**Q: Azure beginner here, and the portal is a maze. My Function App should call Claude through federation, and I'm told it needs a "managed identity". Where do I click?**

Open the Function App resource in the Azure portal and go to **Identity**. From there, either turn on **System assigned** or attach a user-assigned identity. Both kinds work for Workload Identity Federation with the Claude API, and the same steps apply to VMs, VM Scale Sets, App Service and Container Apps.

Once the identity is attached, the platform exposes a local token endpoint. Your code requests a Microsoft Entra token for the identity from that endpoint and exchanges it for an Anthropic access token. Note the identity's **Object (principal) ID** as well, because your Anthropic federation rule matches on it.